Because owners scan a weekly brief rather than file it, a preference of "Best for skill" resolves to the visual artifact, an HTML version of the brief. That setting lives in the `Output preference` entry of the owner's `## Business context` block, under the shared rule in `shared/artifact-style.md`. Anthropic's Small Business plugin has its marketing-monday skill honor whatever is stored there when delivering the growth brief, and it rules out a markdown file as the default.